Kwame, an administrator at an Enterprise-plan engineering firm, wants to change which version of Claude a Slack workspace runs. He finds the control but can't use it, and he also hesitates in case the change is permanent.

The control is the **Claude Tag version** setting in Claude Tag, the product that runs `@Claude` in Slack. It sits on the **Advanced** tab of a workspace's or channel's page, and it is unavailable while Claude Tag is off there. Kwame's workspace is switched off, so the setting stays unavailable until Claude Tag is on there. The enable switch, **Enable Claude Tag in this workspace**, is at the top of the **General** tab.

Switching a workspace or channel between **New**, which is Claude Tag, and **Inherit**, which uses the parent's value, is reversible, so he can change it back.